In a print shop's order system, the event handler is short: when the agent asks for a reprint, it calls the reprint function immediately and reports back. A colleague reviewing it notices that the handler never checks whether that call was allowed.

The agent runs on Claude Managed Agents, and the reprint function is a custom tool, meaning the shop's application executes it rather than Anthropic. Each request arrives as an `agent.custom_tool_use` event, and the event carries `evaluated_permission`, which tells the application whether the call is allowed.

The corrected handler reads `evaluated_permission` first. Only when the call is allowed does it queue the reprint and send a `user.custom_tool_result` event with the result. The arrival of the event is not enough grounds to run the tool, and because the execution happens in the shop's code, that code has to perform the check.